# Five terms in Enterprise Frontier Safeguards onboarding

Platforms that offer Claude to their customers meet these terms when they bring a customer onto Enterprise Frontier Safeguards (EFS).

**User profile.** The object that represents a customer, and the thing that Anthropic approves for EFS. Onboarding is the platform's request for that approval.

**Approval.** Anthropic's decision in favor of a customer's user profile. Until it arrives, Anthropic can refuse that customer's requests in a workspace with EFS on.

**Eligibility list.** A versioned list from Anthropic that the platform matches its customers against. The platform needs the newest version, downloads each version one time and stores that version's ID. It gets access after it is approved and has accepted the EFS terms. The Agreement with Anthropic makes the list confidential: its only permitted use is checking eligibility, and it may be shown only to people inside the organization who need it for that work.

**Eligible.** The standing of a customer who has a direct agreement with the platform and appears on the list. Such a customer has nothing to complete with Anthropic. Eligible is a weaker word than approved: the platform must still mark the user profile and wait for Anthropic to decide.

**Mark.** The flag that the platform sets on a user profile to declare the customer eligible. Setting it tells Anthropic two things: that the platform established eligibility in the way the EFS terms require, and that it holds the required records, which Anthropic might audit. Through the API, the mark can follow profile creation as a second request, or one request can create and mark together. The marking request, like the requests that download the list, is the same one used for zero data retention (ZDR).